**Pausing a tool call to present it in your own interface**

A TypeScript Agent SDK app can put off a tool call by having a `PreToolUse` hook return `permissionDecision: "defer"`. The result that follows reports `stop_reason: "tool_deferred"`. The app presents the pending request in its interface and later continues by resuming with the `session_id` of that same session. The details to display, namely the tool's `id`, `name` and `input`, are in the `deferred_tool_use` field of `SDKResultMessage`.